Would a different design win if the weights shifted? Answering that means moving the criterion weights across a plausible range and noting the points at which the winner flips, the criterion that really carries the decision, and the option that wins under each weighting regime. This sensitivity analysis is a mandatory step, never skipped, in the instructions that the `trade-study-report` skill of Claude for Manufacturing gives Claude, where it is Step 4 of the workflow.